`media-erasure` is the one IAM role left out when an Amazon S3 customer-owned storage bucket moves to a new encryption key in Enterprise Frontier Safeguards (EFS), a Claude Platform beta. Every other role must be allowed to use the new key. That update includes the places where the write conditions of the `transcripts` and `review` roles name the key. The procedure applies to IAM roles that you created with your own tooling.